An operations analyst built activity dashboards on Claude Enterprise's Compliance API and Analytics API. His company is switching to Claude Desktop on its own cloud provider, and he wants similar visibility afterward.

In Claude Desktop on 3P (a third-party provider), OpenTelemetry export to the organization's own collector covers many capabilities of those two APIs. By default it sends metadata only. He should know what that includes: the user's identity and the paths of connected folders are part of the metadata. If an admin turns on skill scanning, a scan summary can also quote the skill.

Should the dashboards need what people typed or what tools handled, an admin can opt in to prompt and tool content. That content goes only to the organization's collector.